**Q: I'm new to this and a little nervous. If I ask Claude for Manufacturing to hook up our unsupported ERP, does it build something custom, and do I paste my password into the chat?**

Often nothing gets built, and the password stays out of the chat. The `custom-connector` skill checks first whether the vendor already ships an MCP connection. The plugin's README says that most of the time one does, quietly, and an admin only needs to turn it on. The README also states that credentials never touch the conversation.

Whatever the skill reaches is mapped onto the same dataset every other skill in the plugin already reads, so nothing downstream changes. Before handing the connection over, it tells you exactly how that connection will eventually break.